Some instructions should change in the same pull request as the code that they describe: a deploy runbook, a review checklist, the conventions for building and testing. Keeping them in the repository means that a person and an agent who clone it work from identical directions. In the Claude Managed Agents beta, the fit for this need is repository skills rather than the Skills API: `.claude/skills/<name>/SKILL.md` files in a GitHub repository mounted on an Anthropic-hosted (`anthropic_cloud`) environment.